**A note to a new teammate: why our Claude agent leaves earlier context alone**

Welcome aboard. You asked why our Messages API client avoids touching `tools`, the system prompt, or old turns once a conversation has thinking blocks in it. The reason is a test Anthropic ran on the Claude API on November 9, 2026, using Claude Opus 5.5 and Claude Fable 5.2.

Start with the configuration, since the results hold for it. The requests used adaptive thinking at `high` effort, with no caching. One tool was defined and `tool_choice` was `none`. The parameter `prefix_mismatch_behavior`, which relates to the prefix checks on thinking blocks that you send back, was set to `"error"`.

In an ordinary conversation that had never been compacted, three separate edits each came back as a 400 error:

1. One more tool in `tools`.
2. A reworded system prompt.
3. A text block removed from an earlier user turn.

You may wonder whether compaction, which summarizes the context once the prompt crosses a token threshold, clears the way. It did not. Anthropic set the trigger at 50,000 tokens and sent a first request of about 55,700 tokens. The reply held a compaction block and then a thinking block. Sending that reply back with one new user turn worked when nothing else changed. Adding a tool or rewording the system prompt in that request produced the 400 error again.

Keep the sample size in mind when you quote this. There was one conversation of each kind per model. On Claude Fable 5.2, the first large conversation's reply contained no thinking block, so Anthropic replaced it with a second conversation, and only the second counts.